**Storing a CSV once for repeated reading**

When an application will ask Claude about the same CSV price list in many requests, pasting its contents into every message works, since the file needs no conversion. Uploading it through the Claude Files API avoids the repetition. The same choice applies to Markdown files. For the upload route, the content type to state explicitly is `text/plain`, as in this Python SDK call:

```python
uploaded = client.files.upload(
    file=("prices.csv", open("/path/to/prices.csv", "rb"), "text/plain"),
)
```

Either route treats the CSV as text. Analyzing it as a dataset calls for the code execution tool and a `container_upload` block.